A platform engineer has been told to set up AI help for the people who carry the pager. He needs a checklist: which Slack rooms, which tools to hook up, and which recurring jobs to run.

The "Claude on call" use case in Anthropic's "The Claude Tag guide for startups" (November 13, 2026) gives example setups. Claude Tag is used by adding @Claude to a Slack channel and adding connectors to the team's tools.

- **Channels:** #on-call, #alerts-ci, #deploy-watch and #support-escalations
- **Connectors:** GitHub, GitLab, Sentry, dbt, PagerDuty, Linear, Datadog, Jira, Grafana and incident.io
- **Threads and routines:** incident response, a morning incident digest, a Monday on-call handoff, a daily health summary and an hourly incident recap

These are examples. An engineer whose team runs GitHub, PagerDuty and Datadog could connect those three, add Claude to #on-call, and begin with the morning incident digest.